Two IDs are required to undo an attachment in the beta Claude Tag API, available only to Claude Enterprise organizations. One identifies the Bundle, the named set of access that Claude uses in Slack. The other arrives in the response to the attach request, as an `id` that starts with `btgt_`. For a channel attachment, that response also contains `type` set to `"slack_channel"`, `slack_channel_id` and `created_at`. The returned object is the Bundle target.